# Troubleshooting Checklist: Messages Missing Between Zoom App Instances

A Zoom App's main client instance and meeting instance can exchange data through the Zoom Apps SDK's `postMessage()`. When a message does not arrive, these questions check the code against the setup and notes in the Zoom plugin's zoom-apps-sdk skill.

**Does the config match the basic setup?** The skill's example loads the SDK and declares four capabilities:

```javascript
import zoomSdk from '@zoom/appssdk';

await zoomSdk.config({
  capabilities: ['connect', 'postMessage', 'onConnect', 'onMessage'],
  version: '0.16'
});
```

**Did both instances connect?** Calling `await zoomSdk.connect()` on one side is not enough. The main client instance and the meeting instance each have to make the call on their own.

**Is the right branch of code running?** An app that behaves differently in each instance keeps the object that `zoomSdk.config()` returns and tests its `runningContext` value. In the skill's example, this version of the call adds `'getRunningContext'` to the capabilities:

```javascript
const config = await zoomSdk.config({
  capabilities: ['connect', 'postMessage', 'onConnect', 'onMessage', 'getRunningContext'],
  version: '0.16'
});

if (config.runningContext === 'inMainClient') {
  await zoomSdk.connect();
}
```

The meeting side makes the same comparison against `'inMeeting'`. If `connect()` is called only inside such a branch, confirm that each context has a branch of its own.

**Was the other instance running when the message was sent?** The Zoom Apps SDK keeps no queue for these messages. Anything posted while the other instance isn't running is lost, and it is not held for later delivery.